**Design note: routing Bundle failures in a Claude Tag sync job**

Our job pushes desired state to Bundles through the Claude Tag API (beta, Claude Enterprise only). Several failures can't be fixed by editing the request body, so the job should hand them to the right person. All four codes below have status `400`.

**Route to someone working in claude.ai**

- `bundle_on_call` marks a Bundle that belongs to the organization's on-call setup. Its message is "bundle_id: the on-call bundle is edited in claude.ai".
- `bundle_attachment_not_supported` marks a Bundle with an attachment that the API can't edit, for instance a project, an environment, the organization, a member's account, a member's one-to-one chat with Claude, or a whole Enterprise Grid.

These two matter for a sync job in particular, because the API refuses the request even if it is a no-op. A job that rewrites unchanged values gets the error too, so it should skip such Bundles. One operation can stay automated for Bundles with an unsupported attachment: the API still allows deleting their credentials.

**Route to the Anthropic account team**

- `cmek_operation_unsupported` appears when the organization uses customer-managed encryption keys (CMEK).
- `cmek_not_ruled_out` covers a wider group: organizations that use CMEK, are approved for it, or have a setup where Anthropic can't exclude it.

Both CMEK codes block the same operations. Repositories and plugins can't be added, and credentials and domain entries can be neither added nor updated. The job can handle the two codes in a single branch that tells the operator to ask the account team what the organization is able to change.